The pattern `^[a-zA-Z0-9_-]{1,64}$` defines what the Message Batches API on the Claude API accepts as a `custom_id`, the unique label of one Messages request in a batch. Read from left to right, it permits the letters a to z in either case, the digits 0 to 9, underscores and hyphens, in a string of 1 to 64 characters. The value `my-first-request` fits the pattern. An empty string, a 65-character string and a label like `report #4` all fail it.